**Prerequisites for connecting an MCP server with the Claude Code CLI**

The Claude Code CLI has two requirements before it can connect a Model Context Protocol (MCP) server, which is a provider of additional tools for Claude Code. First, Claude Code must be installed and authenticated. Second, you need a terminal open in a project directory. The directory's contents don't matter for this purpose: any directory is accepted, and an empty one is fine.